**Finding which Slack workspace a Claude Tag session belongs to**

A Claude Tag session started in Slack serves a thread, channel or direct message, and that conversation can be recorded under a single workspace or under a whole Slack Enterprise Grid. One field covers both cases: a value like `T0123ABCD` names a workspace, a value like `E0123ABCD` can name the Grid, and null means that neither was recorded. In the Compliance API's List remote sessions response (`GET /v1/compliance/apps/sessions/remote`), that field is `workspace_id` inside each session's `slack` object. The remote session messages endpoint is no help here, since `slack` is always null on it.